An application that manages its own Claude API history can shorten it by replacing everything with a single summary message, replaying none of the earlier turns. Alternatively, it can prune bulky tool results and then remove all thinking blocks that come after the pruned point, accepting the loss of that reasoning. These two client-side reductions are the ones that remain valid on Claude models where rewriting earlier turns invalidates later thinking blocks, a behavior of the preserved-thinking check.